Every row in the analytics table for a bike-repair shop's chat widget shows an empty "why did it end" column. The widget streams answers from the Claude Messages API, and the developer's logger copies that value from the first event it receives.

The value she wants is `stop_reason`, the field that says why Claude stopped generating, for example `end_turn` for a natural finish or `max_tokens` when the output limit was reached. In a streamed response, the opening `message_start` event carries `stop_reason` as `null`, so a logger that reads it there always records nothing. The real value arrives in the `message_delta` event. No other event type provides it, so inspecting the remaining events won't help either. Her fix is to write the log row when a `message_delta` event arrives with `stop_reason` filled in.